**What comes back when I retrieve an RBAC Group?**

I'm writing a parser and want to know what shape to expect from the Claude API for one group.

**Answer:** Get RBAC Group (`GET /v1/organizations/rbac_groups/{rbac_group_id}`, a beta organization endpoint for Claude Enterprise organizations only) returns a `BetaRBACGroup` object. The example 200 response has seven fields: `id`, `created_at`, `name`, `role_ids`, `source_type`, `type` and `updated_at`.

```json
{
  "id": "rbac_group_012rppKaSVsmTo6NqRDXQXNF",
  "created_at": "2024-10-30T23:58:27.427722Z",
  "name": "Engineering",
  "role_ids": [
    "rbac_role_016J8xVtKpDq3Wy9ZmN2hR4s"
  ],
  "source_type": "direct",
  "type": "rbac_group",
  "updated_at": "2024-10-30T23:58:27.427722Z"
}
```

Those seven fields are the ones the example displays, so treat it as a sample of the object.